`ANTHROPIC_PROFILE` is one of the environment variables that an Anthropic C# SDK v13 client checks when it was given no credential for the Claude API. The lookup happens when the client is first used. If the variable names a profile that doesn't exist, the exception therefore comes from the first request and not from the constructor, which is where it used to surface. During that lookup, an empty `ANTHROPIC_API_KEY` or `ANTHROPIC_AUTH_TOKEN` is treated as unset.